Say an organization runs a coding assistant and a document summarizer on Claude Platform, and wants only the coding assistant on Enterprise Frontier Safeguards (EFS), the beta offering that pairs Zero Data Retention with the organization's own bucket. It can create a new workspace, set up EFS there and send the coding assistant's requests to it. The summarizer's workspace and Developer API key are untouched by the creation of the new workspace. Limiting EFS to some traffic is done this way, with separate workspaces.